Lena wants to drop a working sample straight into her language-learning app's release pipeline. Her pipeline ships the web and mobile branches together, and she also intends to cap what each session spends. The sample is the Python client from the async tools tutorial for Claude Managed Agents, a beta feature that lets a custom tool run in the background while the client keeps messaging the agent.

Her setup goes beyond what that program was written for. It assumes exactly one `deploy` call, no budget, and no other call waiting on the client, so two branches and a spending cap both fall outside it. Its deployment step is also fake:

```python
def run_deploy(tool_input: dict[str, object]) -> str:
    time.sleep(2)
    if "branch" not in tool_input:
        raise ValueError("branch is required")
    return "Deployed to staging."
```

Before adopting it, Lena has to replace this stand-in with her real deployment code and add failure handling, for example for a stream that ends early.